**With the Smarter Drafter plugin for Claude, I assume I pick the form myself and then paste in every field. Correct?**

No, Claude handles both of those steps. Once you have described the document in a prompt, the Smarter Drafter MCP lets Claude identify the right automation from your Smarter Drafter account. Claude then retrieves that automation's full field schema, meaning the complete set of fields the form contains. With the schema in hand, it asks you only the questions required to complete the form. Your part is to describe the document and reply to those questions, and your replies go on to Smarter Drafter's assembly engine.